**What is Bling MCP? I came across the name in the Claude marketplace.**

Bling MCP is a plugin listed in the Claude marketplace that lets you access and manage your Bling account directly in Claude. MCP stands for Model Context Protocol, and the plugin's listing describes it as the official Model Context Protocol connector for Bling. The same listing calls Bling "Brazil's leading e-commerce platform." That ranking and the word "official" are both the listing's own descriptions. The listing's one-line summary of the plugin reads "Access and manage your Bling directly in Claude," and it offers an "Add to Claude" link.